Anthropic's Enterprise AI Transformation Guide holds that the strategic benefits of AI are as important as financial impact within a return-on-investment (ROI) framework. It names three such benefits as examples: faster time-to-market for new products, improved decision quality that comes from better data analysis, and enhanced employee satisfaction that results from eliminating tedious work.